**If I set `upstream.allowed_ips`, the 10.x servers stay reachable automatically, right? Private ranges are the default in Claude Platform's MCP tunnel proxy.**

They're the default only until you set that key. On MCP tunnels for Claude Platform (research preview), `upstream.allowed_ips` replaces the proxy's built-in RFC1918 list (`10.0.0.0/8`, `172.16.0.0/12`, `192.168.0.0/16`). It does not extend it. After you define the setting, the ranges you wrote down are the ones the proxy dials. An upstream MCP server on a 10.x address therefore needs a covering entry, such as `10.0.0.0/8`, in your list. Before editing, go through your upstream MCP servers, note which private ranges they sit in, and list each of those next to the new CIDR.